A team that built on a particular Claude model should plan for that model to be retired, because Anthropic regularly withdraws older models as it launches safer and more capable ones. Planning a switch takes two pieces of information: what has been deprecated and what to move to. Anthropic publishes both, covering every API deprecation with its recommended replacements, on the Claude Platform page called Model deprecations.